While estimating storage costs for a trivia-game backend, a developer assumes the bucket holding Claude's safety records will grow forever. She then notices that objects written more than a month earlier are gone and suspects a bug.

Her Google Cloud Storage bucket was created for customer-owned storage, the Enterprise Frontier Safeguards (EFS, in beta) feature that keeps a workspace's Sealed Safety Data in the customer's own cloud account. The disappearance is expected and comes from lifecycle rules on the bucket itself.

Removal happens in two stages. Once an object of Sealed Safety Data is 28 days old, the rules delete it. Permanent removal follows at least a day after that. Age is measured per object, so each one runs on its own clock. Her estimate should treat Sealed Safety Data as a rolling window. The 28-day figure is stated for Sealed Safety Data specifically.